**Q: I administer our Claude Enterprise plan, and people keep asking me for the Microsoft 365 integration. We have a BAA with Anthropic. Is there anything I should know before I enable it?**

Yes. Claude for Microsoft 365 is available to use in Claude Enterprise, but some of its features are in beta, and those aren't covered under Anthropic's Business Associate Agreement (BAA). Having accepted the BAA doesn't extend coverage to the whole of Claude for Microsoft 365.

Enabling it also puts a duty on you: administrators who turn on Claude for Microsoft 365 are responsible for ensuring that their workforce uses it in compliance with applicable legal obligations.